Ben has spent an hour checking ports and proxies because his agent won't pick up the design team's asset server. His TypeScript Agent SDK call to `setMcpServers()` returns without the server in `added`, and `errors` holds this text:

```text
Blocked by enterprise policy (allowedMcpServers/deniedMcpServers)
```

The network isn't at fault. An `errors` value that starts with `Blocked by enterprise` means policy refused the MCP (Model Context Protocol) server, not that connecting failed. This message has two possible causes: a `deniedMcpServers` entry matches the server, or an `allowedMcpServers` list is set and leaves it out. Where the list lives decides the remedy. If it is in a settings file that Ben loads through `settingSources`, he can edit that file himself. If it is in managed settings, he has to ask his administrators to change it.